Tomasz maintains an internal tool that serializes every blank form field as `null`. He wants to reuse it to edit where his organization's Claude spans are exported, and he wonders whether those blanks are safe to send.

They are not all accepted. The Claude API's beta Update a Telemetry Destination endpoint (`POST /v1/organizations/telemetry_destinations/{destination_id}`), which edits an organization's OpenTelemetry export target, takes `null` in only these places: `display_name`, `traces`, `traces.endpoint_url`, `traces.content_mode`, `traces.max_content_bytes`, and individual values inside `headers`. The `headers`, `state` and `workspaces` fields themselves can't be `null`.

Tomasz's tool should omit a field that he wants unchanged, since omitted fields keep their stored values (apart from registered headers, which a hostname or port change removes). This body is valid, and it clears the name and removes one header:

```json
{"display_name": null, "headers": {"x-old-token": null}}
```